# How to list your agents in Claude Managed Agents on Amazon Bedrock

Claude Managed Agents is in beta, and on Amazon Bedrock its List Agents operation is a `GET` request to `/anthropic/v1/agents`. The host is regional and takes the form `https://bedrock.$AWS_REGION.amazonaws.com`.

**Step 1: Set the AWS values.** The command below reads `AWS_REGION`, `AWS_ACCESS_KEY_ID`, `AWS_SECRET_ACCESS_KEY` and `AWS_SESSION_TOKEN` from the shell environment.

**Step 2: Send the signed request.** The call is signed with AWS Signature Version 4 (SigV4), which curl performs through `--aws-sigv4`. The session token travels in its own header.

```bash
curl https://bedrock.$AWS_REGION.amazonaws.com/anthropic/v1/agents \
    -H 'anthropic-version: 2026-10-21' \
    -H 'anthropic-beta: managed-agents-2026-04-01' \
    --aws-sigv4 "aws:amz:$AWS_REGION:bedrock" \
    --user "$AWS_ACCESS_KEY_ID:$AWS_SECRET_ACCESS_KEY" \
    -H "x-amz-security-token: $AWS_SESSION_TOKEN"
```

**Step 3: Check the Anthropic headers.** Two optional headers apply to this endpoint. `anthropic-version` is a single string, set here to `2026-10-21`. `anthropic-beta` is an array of beta names, and this request passes one of them, `managed-agents-2026-04-01`.

**Step 4: Read the result.** A 200 response holds a `data` array whose entries have the type `BetaManagedAgentsBedrockAgentListItem`. Every entry carries `type` (always `"agent"`), `id`, a human-readable `name`, `model`, `version`, `resource_arn`, `created_at`, `updated_at` and `archived_at`.

```json
{
  "data": [
    {
      "id": "agent_011CZkYpogX7uDKUyvBTophP",
      "archived_at": null,
      "created_at": "2026-03-15T10:00:00Z",
      "model": {
        "id": "us.anthropic.claude-sonnet-5-5"
      },
      "name": "My First Agent",
      "resource_arn": null,
      "type": "agent",
      "updated_at": "2026-03-15T10:00:00Z",
      "version": 1
    }
  ],
  "next_page": "page_N"
}
```